Hana, a backend engineer at a furniture retailer, has been explaining her lookup function in a long prompt paragraph and parsing Claude's prose for an ID. She wants a structured way to say which function exists and what it needs.

The Claude API's client-side tools do this: the developer declares functions that Claude may request. In the Claude Cookbook's Python customer service agent recipe (April 3, 2024), every tool is a dictionary with three keys, `name`, `description` and `input_schema`:

```python
{
    "name": "get_customer_info",
    "description": "Retrieves customer information based on their customer ID. Returns the customer's name, email, and phone number.",
    "input_schema": {
        "type": "object",
        "properties": {
            "customer_id": {
                "type": "string",
                "description": "The unique identifier for the customer.",
            }
        },
        "required": ["customer_id"],
    },
}
```

The schema has `"type": "object"`. Its `properties` map gives each parameter a type and a description, and `required` lists the parameters that must be supplied.